**Full model list for programmatic tool calling, sorted by family, please.**

Programmatic tool calling, where Claude writes code that calls your tools in a code execution container, works with 19 models:

- **Haiku:** claude-haiku-5-5
- **Sonnet:** claude-sonnet-4-6, claude-sonnet-5, claude-sonnet-5-5, claude-sonnet-5-6
- **Opus:** claude-opus-4-5-20251101, claude-opus-4-6, claude-opus-4-7, claude-opus-4-8, claude-opus-5, claude-opus-5-5, claude-opus-5-6
- **Mythos:** claude-mythos-preview, claude-mythos-5, claude-mythos-5-1, claude-mythos-5-2
- **Fable:** claude-fable-5, claude-fable-5-1, claude-fable-5-2

Whichever model you choose, the request must include the code execution tool at version `code_execution_20260120` or later. Claude Haiku 4.5 is absent from the list on purpose: it accepts that tool version and later ones, but it doesn't support programmatic tool calling.